No zero data retention arrangement comes switched on when you begin calling Claude through Microsoft Foundry. Eligible customers can ask for one whether their deployment is Hosted on Azure or Hosted on Anthropic, and Anthropic decides whether to approve it. The arrangement, legacy zero data retention (Legacy ZDR), takes effect only for an Azure subscription on which Anthropic has turned it on.